**Our invoice-parsing service has been pinned to the same Claude version since launch, and it's finally time to bump it. Is there one starting point for upgrades, or do I piece it together from blog posts?**

There is one starting point. The Claude Platform documentation has a page titled "Migration guides", which gathers the guides for moving from previous Claude versions to the latest Claude models. It lists four guides: one for Claude Fable 5.2 and Claude Mythos 5.2 together, one for Claude Opus 5.6, one for Claude Sonnet 5.6 and one for Claude Haiku 5.5. Decide which model your invoice service should run on, then open the guide that carries that model's name. The same page ends with a "Get help" list for questions that come up along the way.